**I'm parsing `anthropic_access` records from the Claude compliance activity feed. My plan is a strict enum for the resource type with "message" as the only value. Is that safe?**

No, a closed enum will break. In the `anthropic_access` activity from `GET /v1/compliance/activities`, the optional `resource_details` object describes what an Anthropic employee accessed. Its `type` string names the kind of resource; "message", meaning a Messages API request, is one example. More kinds will be added, so clients should accept any value there. Its `id` string is the resource's identifier as your organization knows it, such as the tagged ID "msg_01HX...". Some records do not name a resource at all, so allow for `resource_details` being missing or null.